**The signing secret requirement for Inference hooks**

A signing secret is required to enable Inference hooks, the Claude Enterprise feature in which Anthropic asks your AI security server for allow or deny verdicts. Once the secret exists, Anthropic signs every request, including the connection test, because the setup flow generates the secret before the first test. Your server should therefore reject unsigned requests. One exception applies: an organization that enabled Inference hooks before the secret was required keeps sending unsigned requests until its administrator generates one. Accept those only until the administrator confirms that the secret exists.